**Q: What do I need for `/project` to work in Claude Code?**

The `/project` command, which reports a session's usage under a claude.ai Project, is available on Enterprise plans, depending on your organization's data and compliance setup. It requires Claude Code v2.1.345 or later and feature-flag fetching. The session must also be able to send a Project, which means all of these are true:

- You signed in with your claude.ai account.
- Claude Code uses the Anthropic API directly, with no LLM gateway, Claude apps gateway, or custom `ANTHROPIC_BASE_URL`. It isn't set to use Amazon Bedrock, Claude Platform on AWS, Google Cloud's Agent Platform, or Microsoft Foundry.
- The session isn't a cloud session, which follows a separate rule.
- The `CLAUDE_CODE_ATTRIBUTION_HEADER` environment variable isn't set to `0`.